# Two things the Message Batches API rate limits count

Rate limits for the Message Batches API, which handles Claude Messages requests asynchronously, apply in two places: the HTTP requests made to the Batches API, and the number of requests within a batch that are waiting to be processed. Separately, processing might be slowed depending on current demand and your request volume. A slowdown can leave more requests expiring after 24 hours.